EFS (Enterprise Frontier Safeguards) and Legacy ZDR (legacy zero data retention) both count as zero data retention (ZDR) on Claude Platform. They differ on customer-managed encryption keys (CMEK). You can attach a key to a workspace that uses EFS, whereas CMEK and Legacy ZDR can't share a workspace. EFS is in beta, and it writes the workspace's Sealed Safety Data to storage that you own.